A front-end developer spends her whole day in VS Code. Each time she needs to connect or drop an MCP server for Claude Code she leaves the editor to do it, and she has put off creating her own response style because she does not want to write the file by hand.

The Claude Code VS Code extension covers both tasks since version 2.1.261, released September 4, 2026. That release added an Add server form and a Remove action to the MCP servers dialog, so MCP servers can be added and removed without leaving the IDE. It also added a "Build a custom style" walkthrough to the Output styles menu. The walkthrough writes a custom output style file and lists the new style right away.